Seeing `requires_action` as the stop reason of a Claude Managed Agents (beta) session that will not resume is a cue to compare two lists: the custom tools declared on the agent and the tools registered with your self-hosted sandbox worker. Custom tools run in your code, and a worker answers only what is registered with it. A declared tool that neither a worker nor a client serves is one cause of the pause, which lasts until something posts that tool's result.